**Per-message effort in a fallback retry**

Per-message effort is missing from Claude Opus 4.8 and Claude Sonnet 5, which affects your own retry of a refused request on either model. With no credit token, leave the per-message effort message out. With a credit token, which redeems fallback credit, keep the message when the target is Claude Opus 4.8. When the target is Claude Sonnet 5, drop both the message and the token. Do the same if the retry returns a 400 error for the message.